A web developer for an online furniture shop notices that the catalog page loads slowly and stutters when shoppers scroll through hundreds of items. For a systematic review in Claude Code, she can use the example command in Anthropic's CLAUDE.md guide of November 25, 2025. A custom slash command is a prompt saved as a markdown file in `.claude/commands/`, and this one, `performance-optimization.md`, lists six frontend problems for Claude to check:

```markdown
### Frontend Performance
- Render-blocking JavaScript or CSS
- Missing code splitting or lazy loading
- Unoptimized images or assets
- Excessive DOM manipulations or reflows
- Missing virtualization for long lists
- No debouncing/throttling on expensive operations
```

She invokes it as `/performance-optimization`. The items on unoptimized images, long lists without virtualization, and expensive operations that lack debouncing or throttling are the ones closest to what she sees on the catalog page.